The 2026 State of AI Agents Report, published by Anthropic, found that time gains from AI coding agents were spread across the development lifecycle rather than limited to writing code. Organizations reported gains at nearly identical rates in code generation (59%), research and documentation (59%), code review and testing (59%), and planning and ideation (58%). Three other activities were slightly lower: bug fixing and debugging (54%), code refactoring and modernization (54%), and codebase navigation (52%).